A retired schoolteacher named Otto is planning his first trip to Lisbon. He dreads entering his card details on an airline site, then a hotel site, then a tour operator's site, and asks his granddaughter whether it can all be done at once.

She points him to AUTONOMAD, a travel plugin listed in the Claude marketplace. By AUTONOMAD's own description, the process has three steps. Otto first tells Claude the trip he wants. AUTONOMAD then finds real flights, hotels and tours. Once Otto has picked among them, Claude gives him one link, and that link books all his choices together with a single payment. The listing sums up the effect as "No booking each piece separately." For Otto, that means one checkout covering the flight, the hotel and the tour instead of three.